A bike-shop chain hosts a repair-advice agent on its own server. The developer wants notes synced more often than the 15-second default allows and wants to preview deletions first.

With Claude Managed Agents (beta), a Python `EnvironmentWorker` does both. This worker syncs memory stores at most once every 10 seconds and only logs deletions:

```python
import asyncio
import contextlib
import os
import signal
from anthropic import AsyncAnthropic
from anthropic.lib.environments import EnvironmentWorker


async def main() -> None:
    environment_key = os.environ["ANTHROPIC_ENVIRONMENT_KEY"]
    environment_id = os.environ["ANTHROPIC_ENVIRONMENT_ID"]
    async with AsyncAnthropic(auth_token=environment_key) as client:
        worker = EnvironmentWorker(
            client,
            environment_id=environment_id,
            environment_key=environment_key,
            workdir="/workspace",
            memory_sync_interval=10,  # seconds
            memory_sync_deletions="log_only",
        )
        task = asyncio.create_task(worker.run())
        loop = asyncio.get_running_loop()
        for signum in (signal.SIGINT, signal.SIGTERM):
            loop.add_signal_handler(signum, task.cancel)
        with contextlib.suppress(asyncio.CancelledError):
            await task


asyncio.run(main())
```

The environment key serves as the client's `auth_token` and is also passed to the worker. `SIGINT` and `SIGTERM` both call `task.cancel` on the running task. The `/workspace` working directory must be created before the worker starts.